**What loads and what drops out when a session runs as a custom agent**

A Claude Code session can lose the default system prompt while keeping its `CLAUDE.md` files and project memory. Those two continue to arrive in the normal message flow, and `omitClaudeMd` in the agent's definition doesn't stop them here. The default prompt gives way completely to the custom subagent's prompt, as with `--system-prompt`, except when that prompt is empty. In a `-p` run with a custom agent that brings its own prompt, the git status snapshot is missing too. All of this describes a session started with `--agent`.